**Q: Our wrapper fills in default values for the sampling knobs on every call. Harmless, right, since they're only defaults?**

Usually it isn't harmless. Claude Opus 5.6, Claude Sonnet 5.6, Claude Opus 5.5, Claude Opus 5, Fable 5/5.1/5.2 and Opus 4.8/4.7 no longer have `temperature`, `top_p` or `top_k`, and the Claude API returns a 400 when any one of them is present. The exception in that list is Claude Sonnet 5.6, which can accept a default value before API version `2026-10-21`.

Claude Haiku 5.5 has a slightly different rule: it rejects a non-default `temperature` or `top_p`, and any `top_k` at all. On API version `2026-10-21` it rejects all three at any value, as does every model on that version. Make the wrapper delete the fields.